The old credentials of a replaced beta MCP tunnel in Claude Enterprise are deleted in the final step, after the tunnel is archived, for each install of the old tunnel. On Helm, the credentials are the old install's Secret, by default `mcp-tunnel` in the `mcp-tunnel` namespace. On Docker Compose, they are the old install's `data/` directory, which is deleted by its full path. The commands must not name `mcp-tunnel-3`, the new install.